**Q: Claude keeps chiming in on a thread where we've moved on to chatting among ourselves. Can I hush it there without turning it off everywhere?**

Yes. Send this inside that thread, which must be one Claude is part of:

```text
@Claude !mute
```

Claude Tag then stops replying in that thread, and only that thread, since muting is per thread by design. Other threads carry on as before, and so do the channel's top level, posts from routines, and service notices.

To mute or unmute a thread, you need the same access you'd need to message Claude there. When you want Claude back, send `@Claude !unmute` in the thread or @-mention it there with a request.